Q: If we adopt Serval, do we have to rip out our current ITSM?

A: No. Serval's Claude Marketplace listing says it can either replace or extend an organization's ITSM, its IT service management system. If you replace it, your team manages requests, incidents, problems, changes, and assets inside Serval. If you would rather keep what you have, Serval can sync bi-directionally with your existing system, so information moves both ways between the two. Serval is an AI-native service management platform powered by Claude, built for IT and enterprise service teams, and the choice between replacing and extending is left to each organization.